**Q: I'm new to workload identity federation on the Claude API. What does a "federation rule" actually do?**

A federation rule is an authorization rule that ties an external OIDC identity to Anthropic. In the beta API it appears as a `BetaFederationRule` object with `type: "federation_rule"`.

During token exchange, the rule checks its match conditions against the verified JWT. If they are satisfied, it mints an OAuth access token for the rule's target. That token is scoped to exactly one workspace, and it must be a workspace where the rule is enabled. When a rule is enabled for several workspaces, the caller picks which one at exchange time, so a single minted token never spans them all. You create rules with `POST /v1/organizations/federation_rules`.